# Incident review: requests rejected after a browser use toolset was added

**Summary.** A research agent built on the Claude API stopped working when a release added a browser use toolset entry to its requests. The API rejected every request until the team removed one beta header.

**Background.** The agent has a user-defined `draft_summary` tool whose input is shown live. It relied on fine-grained tool streaming, the feature that delivers tool input as Claude generates it, unbuffered and unvalidated. The team had turned it on by sending the `fine-grained-tool-streaming-2025-05-14` beta header, which enables fine-grained streaming for every tool that leaves `eager_input_streaming` unset.

**Cause.** That header cannot be combined with a browser use toolset entry, and the same restriction covers a computer use toolset entry. A request that carries both is rejected.

**Fix.**

1. The team stopped sending the header.
2. It added `"eager_input_streaming": true` to the `draft_summary` definition. This per-tool field is the replacement for the header and goes on each user-defined tool that needs the feature.
3. It confirmed that the requests still enabled streaming, which the feature also requires.

**Side effects checked.** Other tools with no `eager_input_streaming` value had been streaming in fine-grained mode only because of the header. Without it they went back to buffered streaming, so the team reviewed each one and set `true` where early fragments mattered. One tool already had an explicit `false` and behaved as before, since `false` keeps a tool buffered even when the header is sent.

The event handling code stayed as it was. Fine-grained fragments use the same streaming messages events as standard tool use, and they still concatenate into the full input.